Web fetch works in batch requests on Claude Platform. The tool, which lets Claude retrieve the full content of specified webpages and PDF documents, can be included in the Message Batches API. A web fetch tool call made through a batch is priced the same as a web fetch tool call made in a regular Messages API request.